**How do agents in a Claude Code agent team pass messages to each other, and what makes one go missing?**

Claude Code writes each message to the recipient's mailbox file, which lives under `~/.claude/teams/{team-name}/inboxes/`. Delivery depends on that write. If Claude Code can't create or update the file, the teammate receives nothing. Example causes are a full disk, a directory that isn't writable, and another agent holding the inbox lock for too long. Since v2.1.224, a failed write produces an error in the sending agent's tool result; earlier versions reported the message as sent anyway. Lock contention is transient and clears when the message is resent. For the other two causes, check free disk space and whether your user can write to `~/.claude/teams` and its files.